Setting `permission_policy` to `{"type": "auto"}` turns on server evaluation of tool calls in Claude Managed Agents (beta). Place it in a toolset's `default_config` to cover the whole toolset, or in a `configs` entry to cover one tool. Both the agent toolset and MCP toolsets accept the value, and a custom tool takes it in its own definition. In the API, `auto` is not the default for any toolset. A Python example for the whole agent toolset:

```python
tools = [
    {
        "type": "agent_toolset_20260401",
        "default_config": {"permission_policy": {"type": "auto"}},
    },
]
```